# Audit finding: a Managed Agents environment created without `networking`

**Product:** Claude Managed Agents (beta, header `managed-agents-2026-04-01`), cloud environment, Python SDK.

**Observation.** A developer first tried the Claude Console form for creating an environment, which opens with **Limited** selected and nothing else allowed. The developer then scripted the setup and assumed that the API starts from the same place:

```python
environment = client.beta.environments.create(
    name="orders-sync",
    config={"type": "cloud"},
)
```

**Effect.** A create request that leaves out `networking`, the field that governs the sandbox's outbound traffic, receives `unrestricted`. In that mode the sandbox has full outbound access, apart from a general safety blocklist. The mode also places no limit on the `web_search` and `web_fetch` tools.

**Assessment.** This agent talks to one known API. `unrestricted` carries risks that need review before use, and it suits only an agent that must reach sites nobody can list in advance. The other mode, `limited`, confines the sandbox to the hosts in `allowed_hosts`, with additional access when `allow_package_managers` or `allow_mcp_servers` is `true`.

**Remediation.** State the mode in every API request and name the hosts:

```python
environment = client.beta.environments.create(
    name="orders-sync-limited",
    config={
        "type": "cloud",
        "networking": {
            "type": "limited",
            "allowed_hosts": ["api.example.com"],
        },
    },
)
```

**Follow-up.** Grant only the network access that the agent requires, and audit the host list regularly. If the web tools need tighter bounds than the environment sets, add `allowed_domains` or `blocked_domains` to the tool's entry in the agent toolset.